Before a product launch, an operations lead at a travel booking firm needs the full picture of what her production workspace may use. Her workaround has been to take the workspace's custom values and fill in the gaps from her notes on the company-wide settings.

One request to the Claude API's List Workspace Rate Limits endpoint (beta) replaces that merging, provided `include_inherited` is set to `true`:

```bash
curl "https://api.anthropic.com/v1/organizations/workspaces/$WORKSPACE_ID/rate_limits?include_inherited=true" \
    -H 'anthropic-version: 2026-10-21' \
    -H "Authorization: Bearer $ANTHROPIC_API_KEY"
```

The response then covers every group with organization-level limits that the workspace can see, even groups where the workspace has no override of its own. For each group it lists the values inherited from the organization alongside the workspace's overrides, and every value's `source` field says which kind it is. Without the parameter, which defaults to `false`, she would receive only the overridden groups and limiter types.